**WorktreeCreate doesn't cover `git worktree add` through Bash**

WorktreeCreate hooks in Claude Code run when Claude Code itself creates a worktree, for example at a `claude --worktree` launch. They don't run when Claude adds a worktree by executing `git worktree add` with the Bash tool. To inspect or block that command, configure a `PreToolUse` hook, which runs on tool calls, with the `Bash` matcher. The script path below is a placeholder for your own script:

```json
{
  "hooks": {
    "PreToolUse": [
      {
        "matcher": "Bash",
        "hooks": [
          { "type": "command", "command": "/path/to/check-command.sh" }
        ]
      }
    ]
  }
}
```